**The Claude Managed Agents tool runner is supposed to reconnect by itself, so why did my custom tools stop executing mid-turn after my own stream dropped?**

In the standard TypeScript wiring (beta), the runner lives only as long as your event loop:

```typescript
const stop = new AbortController();
try {
  await Promise.all([runTools(), followSession(stop.signal).finally(() => runner.abort())]);
} finally {
  stop.abort();
}
```

`runner` comes from `client.beta.sessions.events.toolRunner`, `runTools()` iterates it, and `followSession` is the loop you write, passing the signal to its requests. When `followSession` returns, `.finally` aborts the runner. A stream can fail or end with no error before the turn is over, so a loop that returns at that point shuts the runner down early. Make `followSession` reconnect until it reads the status that ends the turn.